**`ZoomVideoSDKErrors`: audio and video errors (Zoom Video SDK for Linux)**

`ZoomVideoSDKErrors`, the Zoom Video SDK Linux error enum, contains four audio and video codes according to the Zoom plugin's API reference in anthropics/knowledge-work-plugins. The audio pair is `Session_Audio_Error` (4001) and `Session_Audio_No_Microphone` (4002). The video pair is `Session_Video_Error` (5001) and `Session_Video_Device_Error` (5002). Their full identifiers, with the enum's prefix, are shown here.

```cpp
// Audio/Video errors
ZoomVideoSDKErrors_Session_Audio_Error = 4001,
ZoomVideoSDKErrors_Session_Audio_No_Microphone = 4002,
ZoomVideoSDKErrors_Session_Video_Error = 5001,
ZoomVideoSDKErrors_Session_Video_Device_Error = 5002,
```